Some work with AI is a partnership, with the person and the AI thinking creatively together and sharing in the execution of the task. Among the three ways of engaging with AI that Claude Academy's AI Fluency course presents, this collaborative one carries the name Augmentation, and it appears in the lesson "Why do we need AI Fluency?".